**Q: What should my driver methods return? Do clicks need to send back some status object?**

No status object is needed. In a computer toolset driver for the Anthropic TypeScript SDK, meaning a subclass of the beta class `BetaAbstractComputerToolset20260801`, only three tools have structured results. Both `screenshot` and `zoom` return a `BetaScreenshotResult`, and `cursor_position` returns a `BetaComputerCursorPositionResult`. Every other tool, including clicks, `scroll` and `type`, returns either nothing or one line of text for the model to read. This pair shows both styles, with `this.backend` standing for your own connection to the desktop:

```ts
protected override async screenshot() {
  return { data: await this.backend.pngBase64() };
}

protected override async type_(ctx: BetaToolsetCallContext, input: BetaComputerTypeInput) {
  await this.backend.type(input.text);
}
```